The `stakeholder-summary` skill, which belongs to the commercial-legal plugin in Anthropic's claude-for-legal repository, addresses what Claude should do when a contract review comes back clean. Its tone guidance says that if the honest summary is "this is fine, sign it," Claude should say that. The skill adds a specific prohibition: "Don't pad a clean review into three paragraphs to look thorough."